**Q: Weird one. My Python connector rejects a file from Claude with `isError` set to true, but the rejection comes through looking like it worked. I figured `content` was optional on an error?**

Treat it as required. On a server built with the low-level `Server` in `mcp` 2.3.0 that handles Claude uploads through the experimental `io.modelcontextprotocol/files` extension, every result with `resultType` `"complete"` must hold a valid `content` list. When the list is missing, the Python SDK can drop `isError`, and your refusal looks like a success.

```python
return {
    "resultType": "complete",
    "isError": True,
    "content": [{"type": "text", "text": "This folder is full. Choose another folder."}],
}
```

For a refusal, put a sentence in `content` that the user can act on. Successful `complete` results need the list as well.